**Writing an internal FAQ about our Claude API setup. Are there exceptions to ZDR or HIPAA retention terms that I should list?**

List two. Under a zero data retention (ZDR) arrangement or HIPAA readiness, Anthropic may still retain data where the law requires it, and it may retain data that its automated trust and safety systems have flagged. When a chat or session is flagged, Anthropic may keep the inputs and outputs for up to 2 years.

These exceptions apply regardless of which arrangement your organization has, so avoid wording like "nothing is ever retained." An accurate line for your FAQ: neither arrangement is an absolute guarantee, because legally required data may be retained and flagged chats or sessions may be held for as long as 2 years.